Haloo Trademark Clearance, the Claude marketplace listing that connects Claude to Haloo's trademark search, limits each search to one mark in one jurisdiction. Global clearance is not handled by a single search. It runs as separate searches, jurisdiction by jurisdiction, so a mark that needs clearance in three jurisdictions takes three searches.